**`telemetry_destinations.list` and `.delete` (Anthropic Python SDK, beta)**

`client.beta.organization.telemetry_destinations.list(**params)` returns an organization's telemetry destinations as a `SyncPageCursor[BetaTelemetryDestination]`, using GET /v1/organizations/telemetry_destinations. On the same resource, `delete(destination_id)` removes one destination through DELETE /v1/organizations/telemetry_destinations/{destination_id} and returns a `BetaDeletedTelemetryDestination`. Both methods are part of the beta namespace of the Anthropic Python SDK, and `client` in the lines below is the SDK client.

```python
page = client.beta.organization.telemetry_destinations.list()
deleted = client.beta.organization.telemetry_destinations.delete(destination_id)
```